To see each flagged cash risk with its dollar impact and affected window, an owner opens the Risks sheet, one of three in the forecast workbook alongside Summary and Detail. The file name carries a date, following the pattern `cash-flow-snapshot-[YYYY-MM-DD].xlsx`. Before building it, Claude reads `xlsx/SKILL.md`. These workbook rules are set by the cash-flow-snapshot skill of Anthropic's small-business plugin.